An employment lawyer at a logistics company has just read a review of an offer letter for a new dispatcher. The findings are clear, but she wants to know what her options are now, and she does not want the tool choosing for her.

The `/hiring-review` skill in the employment-legal plugin of Anthropic's claude-for-legal GitHub repository is written for this. It tells Claude to end each review with a next-steps decision tree, a short set of possible actions for the reader to choose from. The tree follows the `## Outputs` section of the plugin's configuration file, stored at `~/.claude/plugins/config/claude-for-legal/employment-legal/CLAUDE.md`.

The skill states the division of labor directly: "The tree is the output; the lawyer picks." Claude lays out the branches and she selects one. This matches the plugin's README, which says a lawyer reviews, verifies, and decides.